**Telling who cut the agent off**

Ravi builds a coding assistant for a game studio with the TypeScript Agent SDK. Runs are sometimes cut short, and he cannot tell whether a person pressed stop or something else ended the work. His metrics put every case into one bucket.

An `Interrupt` hook callback receives the source of the interrupt and the reason for it. In `InterruptHookInput`, `source` is `"user"`, `"session"` or `"system"`, and `reason` is `"stop"`, `"permission_denied"`, `"rewind"` or `"other"`. The optional `via` field is `"terminal"` or `"client"`.

```typescript
function interruptLabel(input: HookInput) {
  if (input.hook_event_name !== "Interrupt") return;
  return `${input.source}/${input.reason}/${input.via ?? "unknown"}`;
}
```

This hook input requires Agent SDK v0.3.335 or later, so Ravi checks the installed version of `@anthropic-ai/claude-agent-sdk` first. He then uses the label as the key for his metrics.